Two teams at a sports-news publisher compare notes in December 2026. The headline tool, which calls the Claude API, can no longer use its model. The match-recap tool, on Amazon Bedrock, runs the same model without trouble. Both use Claude Sonnet 4.5, and each team suspects a bug on the other side.

Neither has one. Claude Sonnet 4.5 (`claude-sonnet-4-5-20250929`) was retired on Nov 30, 2026. That date covers the Claude API, Claude Platform on AWS, Claude Models on Google Cloud (Anthropic managed) and Microsoft Foundry. Amazon Bedrock sets its own schedule, and its `bedrock-runtime` still serves Claude Sonnet 4.5.

The headline team needs a model that is still available on the Claude API. The current Sonnet is Claude Sonnet 5.6, with the ID `claude-sonnet-5-6`. The recap team's timeline depends on Bedrock's schedule.